Tax-exempt status for a Claude Team plan account can't currently be set while signing up. It is arranged after subscribing: the organization sends its tax-free verification document to Anthropic's Support team, using the message icon in the bottom right of the Help Center. Once the Billing team has reviewed the document, Anthropic can manually mark the billing account as exempt and issue a credit note that refunds any tax charges.